**Same account, still not connected**

Someone signs in to Claude Code and to the Claude in Chrome extension with one claude.ai account, yet Claude's browser tools report "Browser extension is not connected". If that person is a member of several claude.ai organizations, the two sign-ins may point to different organizations. A shared account is not enough in that case, because Claude Code's Chrome integration also requires the extension and Claude Code to be in the same organization.